`Read-only file system` can appear on Linux and WSL2 even for a folder that you told Claude Code's Bash sandbox to accept writes in. The error occurs when the folder wasn't created before it was allowed. To avoid it, make the folder first and only then put its path, such as `/tmp/build`, in the `sandbox.filesystem.allowWrite` list in `~/.claude/settings.json`. Pick a location that isn't on `$PATH` or beside shell startup files such as `~/.bashrc`.